**`agent_cost` in tau2-bench results**

`agent_cost` is a per-simulation field in the `results.json` file produced by Sierra's tau2-bench. It holds a dollar cost that has already been computed. The tau2-bench reference file of the eval-audit-and-sweep skill, from Anthropic's "Picking the Right Model" workshop, marks it as "pre-computed $; no need to re-price", so a sweep script can read the value directly rather than pricing the token counts itself.